The `enabled` type of the Claude API `thinking` parameter turns on extended thinking for older Claude models, the ones that do not use adaptive thinking. It comes with `budget_tokens`, a fixed number with two limits: a minimum of 1024, and a value less than `max_tokens`. Newer models differ, since `budget_tokens` returns a 400 on Fable / Mythos 5/5.1/5.2, Opus 4.7+, Sonnet 5+ and Claude Haiku 5.5. These Python SDK arguments satisfy both limits:

```python
max_tokens=16000,
thinking={"type": "enabled", "budget_tokens": 4096},
```